**Oops: my code threw away the response from creating a Managed Agents session. Have I lost the ability to update its GitHub repo resource?**

You haven't. Updating a repository resource on a Claude Managed Agents session (beta) requires that resource's `id`, spelled `ID` in C# and Go, and there are two places to get it. The first is the session creation response, which is the one you discarded. The second is the list endpoint, which you can call after the session exists:

```
GET /v1/sessions/{session_id}/resources
```

Take the `id` of the repository from that listing and use it in your update, such as an authorization token rotation. In the Python SDK, the matching method is `client.beta.sessions.resources.list()`. Resource IDs look like `sesrsc_01ABC...`.